The manual loop, where your own code handles tool calls, tool results and conversation management, is the way to use tools with Claude from Rust. The Rust SDK doesn't include a tool runner, the beta helper that automates those steps. The tool runner ships in the Python, TypeScript, C#, Go, Java, PHP and Ruby SDKs.